**How to print on/off changes from the Claude Compliance API feed**

This procedure turns boolean setting changes into readable lines. It uses plain Python on the JSON returned by `GET /v1/compliance/activities`.

1. Take a `ClaudeOrganizationSettingsUpdated` activity from the response's `data` array and read its `updates` array.
2. Map the `type` values of interest to labels. `chat_enabled` is the chat setting, `claude_ai_design_enabled` is the Claude Design setting, and `allow_member_data_export` is the per-member self-serve data export setting. Each has boolean or null values.
3. Give two settings their own wording for a null `previous_value`. For `member_usage_ring_enabled`, which shows members a usage ring in the message box, null means the setting was never set and reads as off. For `browser_captcha_attempts_enabled`, which lets members have Claude attempt websites' CAPTCHAs and other human checks in its browsers, null means the setting was never set and the default applied.
4. Print null literally for the others.

```python
LABELS = {
    "chat_enabled": "Chat",
    "claude_ai_design_enabled": "Claude Design",
    "allow_member_data_export": "Member data export",
    "member_usage_ring_enabled": "Usage ring",
    "browser_captcha_attempts_enabled": "CAPTCHA attempts",
}
NULL_BEFORE = {
    "member_usage_ring_enabled": "not set (off)",
    "browser_captcha_attempts_enabled": "not set (default)",
}

def describe(activity):
    for update in activity["updates"]:
        kind = update.get("type")
        if kind not in LABELS:
            continue
        before = update.get("previous_value")
        if before is None:
            before = NULL_BEFORE.get(kind, "null")
        yield f'{LABELS[kind]}: {before} -> {update.get("current_value")}'
```

A usage ring entry that goes from null to `true` prints as `Usage ring: not set (off) -> True`.